A product counsel at a software company learns that engineers are building a customer-facing feature on another company's model. The vendor contract was checked last year against how employees use the model internally, and she asks whether that check still suffices.

The `vendor-ai-review` skill in Anthropic's claude-for-legal repository says that "builder context adds a layer," using builder to describe a company that uses a vendor's model as a foundation. In that position the vendor's terms also govern what the company can offer its own customers, and some terms prohibit certain downstream uses.

The skill therefore says to check use restrictions against the product roadmap, not just current internal workflows. For this counsel, the planned feature and others on the roadmap need to be compared with the vendor's use restrictions, because the earlier check covered internal use only.